An internal chargeback script at a city fire department's training office marks any attempt with nonzero tokens as "paid." The drill-scenario writer it tracks runs on `claude-opus-5-6` with a backup model, and some rows show hundreds of input tokens with zero output.

Those rows come from server-side fallback, the beta Claude API feature (header `server-side-fallback-2026-07-01`) that retries a refused request on another model. A declined attempt reports its tokens in `usage.iterations` whether or not it is billed, so a nonzero count proves nothing about the charge.

The script needs a second signal. An attempt that declined before any output is billed only in the billed categories. Its category is in `trigger.category` on the `fallback` block that follows the attempt, and the script compares that value with the billed categories. An attempt that declined partway through its output needs no such check, since it is always billed.